**I assumed `create_subagents` blocks until the helpers finish, like a normal function call. Is that how the Cookbook version works?**

It doesn't block. In the async subagents pattern of the Claude Cookbook recipe "Async multi-agent orchestration" (June 2026, Python SDK with asyncio), the spawn tool returns immediately, and the helpers run concurrently in the background alongside the lead agent. The sample run with `claude-opus-4-8` shows this: the lead called `get_status`, the tool that reports each helper's state, directly after spawning, and all three helpers were still working.

```
[lead] get_status({}) → helper1: active helper2: active helper3: active
```

The helpers' results came later as messages, which the lead picked up with `wait_for_message`. Besides `active`, the tool's description lists `idling`, `done` and `crashed` as possible statuses.